Rafael leads a small team building a literature-review tool on Amazon Bedrock. One line of work produced an odd summary, and he has been digging through a shared spreadsheet to find which Claude agent handled it and what instructions it had.

Get Session Thread (Amazon Bedrock), in the Claude API's beta Managed Agents interface, retrieves one execution thread of a session with `GET /anthropic/v1/sessions/{session_id}/threads/{thread_id}`, and its example response carries an `agent` object. That object contains `id`, `description`, `mcp_servers`, `model`, `name`, `skills`, `system`, `tools`, `type` and `version`. The example's `type` is `"agent"`. Some of its values, with `id`, `system`, `model` and `tools` left out here:

```json
{
  "description": "A focused research subagent.",
  "mcp_servers": [],
  "name": "Researcher",
  "skills": [],
  "type": "agent",
  "version": 1
}
```

Rafael fetches the thread and reads `agent.name`, `agent.version` and `agent.system` in place of the spreadsheet.